**I dropped some old thinking blocks a few turns ago on Claude Haiku 5.5, but I still have them in my database. Restoring them gets me closer to the original history, so it should be harmless, right?**

It isn't harmless. Haiku 5.5 has preserved thinking, where the Claude API checks each thinking block against the conversation that produced it. The turns generated since your removal were produced while those blocks were absent. Putting a removed block back invalidates the thinking produced while it was gone, so you would lose your newer reasoning. Once a block is removed, leave it out for the rest of that conversation. Record the removal, so that code loading from the database doesn't restore the blocks by accident.